**How can I tell whether prompt caching is really working in my Claude agent loop?**

Look at the cache-read share in each response's `usage`. In an agent loop on the Claude API, the majority of input tokens should arrive as cache reads. Compare `cache_read_input_tokens` against the sum of `input_tokens` (uncached input) and `cache_creation_input_tokens` (cache writes).

When reads look small beside that sum, check two things. First, confirm that caching is engaged on your requests. Second, verify that the prefix, meaning the opening portion of the prompt, stays the same from one request to the next.